Code that parses a tool-calling response from the Claude Messages API may find another item before the call itself: a block with empty text and a signature. That item is a thinking block. In this `content` array, returned by `claude-opus-5-6`, it comes first and the `tool_use` block with the tool call follows.

```json
"content": [
  { "type": "thinking", "thinking": "", "signature": "EosnCkYICxIMMb3L" },
  {
    "type": "tool_use",
    "id": "toolu_01T1x1fJ34qAmk2tNTrN7Up6",
    "name": "get_weather",
    "input": { "city": "San Francisco" }
  }
]
```